**Code review: a Claude Code mod pane that shows a patch**

The mod under review draws in `Pane`, a render site that the terminal, the Desktop app, and the VS Code extension all render. Its `ui.render` hook returns a `Box` that holds a `Code` block and a `Button`. The props in question are these, and the button also sets `hotkey`:

```js
// Box
{ borderStyle: 'rounded' }
// Code
{ format: 'diff' }
// Button
{ children: '✓' }
```

**1. The border name is wrong.** `'rounded'` is not a valid style, and a `Box` with an unrecognized `borderStyle` draws without a border. The accepted names are `'single'`, `'double'`, `'round'`, `'bold'`, `'singleDouble'`, `'doubleSingle'`, `'classic'`, `'arrow'`, `'dashed'`, and `'quote'`. Change it to `borderStyle: 'round'`.

**2. The button has no usable name.** With `label` unset, it falls back to the text in the children, which here is a check mark. A screen reader announces a `Button` by its `label` in both the Desktop app and the VS Code extension, so add `label: 'Apply patch'`.

**3. The hotkey can't be advertised everywhere.** VS Code ignores `hotkey` on a `Button`, and people there use a click, or Enter after the button has focus. The extension also passes over `plain`, `autoFocus`, `action`, `hover`, `variant`, and `role`, so none of those will change the button there.

**4. Expect raw diff text in VS Code.** `format` is among the `Code` props that the extension ignores, with `language`, `path`, `startLine`, and `wrap`. The patch will appear there as plain diff text, uncolored and without line numbers. Confirm that the pane still makes sense that way.